An indie game studio closed its weekend playtest with thousands of free-text reactions, and the producer wants a mood tally before the next planning meeting. The replies aren't needed in real time.

This suits the Message Batches API, which handles Messages API requests asynchronously at half the standard price. Most batches complete within 1 hour, and the maximum is 24 hours. In the Anthropic Python SDK, each reaction becomes its own `Request` for Claude Haiku 5.5 with effort set to low:

```python
requests = [
    Request(
        custom_id=f"classify-{i}",
        params=MessageCreateParamsNonStreaming(
            model="claude-haiku-5-5",
            max_tokens=1024,
            output_config={"effort": "low"},
            messages=[{
                "role": "user",
                "content": f"Classify as positive/negative/neutral (one word): {text}",
            }],
        ),
    )
    for i, text in enumerate(items_to_classify)
]
batch = client.messages.batches.create(requests=requests)
```

A request contains a single user message with the instruction and the reaction. The limit is 1024 because Claude Haiku 5.5 thinks by default and that thinking counts toward `max_tokens`.